`AnthropicFullAccess`, `AnthropicLimitedAccess`, and `AnthropicReadOnlyAccess` are AWS managed policies for Claude Platform on AWS. A principal with any of them already holds `sts:GetWebIdentityToken` and `sts:TagGetWebIdentityToken`, the two AWS STS actions that every caller of the platform needs. Administrator access includes both as well. A custom IAM policy has to grant the pair itself.